**Q: What does MCP offer for caching, and is there anything for versioning tool call results?**

The Model Context Protocol (MCP) revision that was most recent as of the 2026-11-16 roadmap added two caching fields, `ttlMs` and `cacheScope`, to list results and resource reads. They came from the Specification Enhancement Proposal SEP-2549. Versioning tool call results is planned work. The roadmap has the Transports Working Group extending the caching approach to support ETags, which should allow versioning the results of primitives, tool calls in particular. ETag support is part of the HTTP-Native Transport Unification and Hardening priority area, and like other roadmap items it may change or be deferred.